Resending a request that creates something risks producing a duplicate resource. To avoid that, the Anthropic Rust SDK, a beta library for the Claude API, limits retries on some create methods to a 429 response or a failure to connect, leaving out the other errors it normally retries, such as 5xx server errors. One method handled this way is `client.messages().batches().create()`.